**Q: How does registry-browser know what skills a registry contains? Does it treat every registry the same way?**

It handles two kinds differently. The registry-browser skill in the Legal Builder Hub plugin, from Anthropic's anthropics/claude-for-legal repository, tells Claude to go through each watched registry and gather an index. For a GitHub repo, Claude fetches the `skills/` directory listing and the frontmatter of each `SKILL.md`, specifically the name and description fields in the header block at the top of the file. For a marketplace-style registry, Claude fetches the registry's own index instead. Fetching these indexes is the first step of the skill's workflow, and the search step runs against the names and descriptions collected.